Three AWS-related routes to Claude support discounted retries after a refusal, and they follow two different header rules. A `server-side-fallback-2026-07-01` or `server-side-fallback-2026-06-01` header is a valid choice on just one of them, Claude Platform on AWS, whose four options mirror the Claude API's. Both Bedrock routes, Amazon Bedrock and Amazon Bedrock (bedrock-runtime), stop at `fallback-credit-2026-07-01` and `fallback-credit-2026-06-01`, which Claude Platform on AWS also lists. All of these headers opt a Messages API request in to the fallback credit beta.